A procurement analyst evaluating Stairwell's security platform needs to record which component actually catches malicious software and which part the AI model plays. Anthropic's case study on Stairwell separates the roles. Core malware detection belongs to Maleval, Stairwell's proprietary system. Claude enhances the platform's ability to process and explain security threats. The case study adds that Claude analyzes programs and files collected from customer systems, which helps identify potentially malicious software that traditional security tools might miss. The analyst's notes should therefore list Maleval under core detection, and Claude under processing and explaining threats and analyzing the collected programs and files.